Designers on Hamid's team review MCP Apps through a shared MCP Inspector that sits behind a reverse proxy. Hamid has already routed the sandbox and the app documents through public hostnames, and now the Inspector has to use those addresses.

The MCP Inspector web backend has two environment variables for running its MCP Apps support behind a reverse proxy. `MCP_SANDBOX_FULL_ADDRESS` takes the public URL of the MCP Apps sandbox proxy. `MCP_APP_ORIGIN_FULL_ADDRESS` takes the public origin that app documents are served from, for apps that declare `_meta.ui.domain`.

```bash
MCP_SANDBOX_FULL_ADDRESS="$PUBLIC_SANDBOX_URL" \
MCP_APP_ORIGIN_FULL_ADDRESS="https://apps.example.com" \
mcp-inspector --web
```

The local ports have their own variables: `MCP_SANDBOX_PORT` (default `6275`) for the sandbox and `MCP_APP_ORIGIN_PORT` (default `6278`) for the app-origin server.